**Letting a model judge an action in Claude Code**

When an allow-or-block decision should come from an LLM instead of a script, Claude Code offers a prompt-based hook. If the check needs a verifier that can use tools, an agent hook is the fit. They are selected with these values:

```json
"type": "prompt"
"type": "agent"
```

These two sit alongside `command`, `http` and `mcp_tool`, for five hook types in total. Support varies by lifecycle event, so check that the chosen event accepts the type before configuring it.